**Signing in instead of pasting a key**

Some services, such as Amplitude, let an admin connect Claude by signing in rather than supplying an API key. The sign-in should use an account created for Claude, not the admin's own login, and it happens through a button on the connect form like **Sign in with Amplitude**. The choice between **Paste an API key**, which starts selected, and an option like **Sign in to Amplitude as Claude** is made earlier, under **How Claude authenticates** in Claude Tag's **Add a connector** dialog.